"Why does the capital of France still get no reasoning?" asks the author of a pub quiz app. She wants a "how I got there" note under every answer, so she keeps raising effort on her Claude API requests, expecting some level to make a `thinking` block appear each time.

No effort level guarantees a block. With adaptive thinking, Claude skips thinking on requests that it can answer directly, and a one-word geography fact is that kind of request. Her interface has to handle answers that arrive without reasoning, for example by hiding the note.

Effort is still the right control for a different problem. If tricky multi-step riddles came back without thinking and clearly needed more reasoning, raising effort for those requests is the fix.